**Q: My understanding is that in the Claude for Financial Advisors plugin's pre-meeting skill, Capital Group research can't be used to fill a gap in the client's own data. Is that right?**

That's right. The pre-meeting skill treats the research platform, with Capital Group's as its example, as an asset manager's published research that is read for a topic and never for the household. It never stands in for a CRM fact, a portfolio figure, a plan value or a meeting note. If a portfolio figure didn't come back from the portfolio system, for instance, Claude does not substitute anything from a research piece in the prep doc.